**Choosing where a permission change goes in the TypeScript Agent SDK**

A permission change meant for the current session only uses `"session"`. One aimed at global user settings uses `"userSettings"`. Projects have two targets: `"projectSettings"` for per-directory project settings and `"localSettings"` for local project settings. The fifth value, `"cliArg"`, stands for a CLI argument. The chosen string goes in the `destination` field of a `PermissionUpdate`:

```typescript
{
  type: "addDirectories",
  directories: ["/data"],
  destination: "userSettings"
}
```

The TypeScript Agent SDK names this set of five values `PermissionUpdateDestination`.